**Old tool results, some with images, are filling my conversation. How can I get rid of them if I'm not supposed to edit history?**

Use the Claude API's context editing feature. It clears old tool results later in a conversation, including any images inside them. Two things go in the request:

- `context_management`, with an edit of type `clear_tool_uses_20250919`
- the beta header `context-management-2025-06-27`

This replaces clearing in your own code. On Claude models with preserved thinking, such as Claude Opus 5.6, client-side clearing, shortening, or re-encoding of content you already sent makes the thinking after it invalid. Leave the tool results you sent as they were, and request the clearing through `context_management`.